# Worked Example: When Does Each Page of an MCP List Go Stale?

A Model Context Protocol (MCP) client, following specification revision 2026-07-28, fetches a three-page `resources/list` result. Each page arrives with `ttlMs`, the number of milliseconds for which the client may treat it as fresh. A response is fresh while `now < t_received + ttlMs`, where `t_received` is the local time of arrival.

| Page | Received | `ttlMs` | Stale from |
| - | - | - | - |
| 1 | 10:00:00 | `600000` | 10:10:00 |
| 2 | 10:00:20 | `600000` | 10:10:20 |
| 3 | 10:00:40 | `60000` | 10:01:40 |

Pages 1 and 2 have equal TTLs yet expire 20 seconds apart, because each page's clock starts at its own arrival. Page 3 has a much shorter TTL. MCP servers MAY do this, and a long TTL for the early pages of a stable list with a short TTL for the last page is one permitted pattern.

At 10:05:00 the client needs the list. Every page is a separately cacheable response, as with paginated resources under HTTP `Cache-Control`, so the client checks them one at a time. Pages 1 and 2 are still fresh and come from the cache. Page 3 has expired, so the client SHOULD re-fetch it using page 3's cursor, the request parameter that selects that page. The new copy starts a new clock with whatever `ttlMs` it carries.

The assembled list now combines data from 10:00 and 10:05. MCP gives no cross-page consistency guarantee, so if resources changed on the server during those minutes, the client may observe a duplicated entry or a gap.